Olga uploaded a small team plugin with no MCP server and no CLI, just a hook that posts to a URL and a folder of notes. She expected the mildest rating and got `privileged`.

That result follows the rules of the `reach` field in the Plugins API (Claude Enterprise organizations only), which rates a served version `remote`, `privileged` or `contained`. A version that is not `remote` is `privileged` when it declares any of these:

- a hook of any type, even one that posts to a URL
- a monitor
- a language server
- settings
- a Claude Code workflow

Her hook alone explains the rating. The notes folder could matter as well: any file in a `workflows/` folder at the Plugin's root counts as a Claude Code workflow, whatever she meant it for.